A product manager who wants to see how their onboarding flow stacks up against two rival products needs a feature comparison, a view of strengths and weaknesses, and the strategic implications. Anthropic's product-management plugin shows an example workflow in its README that ends in a brief with those contents. Claude opens by asking "Which competitor(s) or feature area do you want to analyze?", and once the user names the two competitors, it researches how they approach onboarding and writes the brief. The command that starts this workflow is:

```
/competitive-brief
```

The plugin lives in Anthropic's knowledge-work-plugins repository on GitHub.